A developer working in a remote shell over SSH runs your CLI and needs to sign in through a browser. A prompt such as "paste the URL from your browser here" is not an allowed workaround, and neither is a prompt for the code from the callback. Ask the user to forward the local redirect URI's port instead. Sign in with Claude (beta) forbids pasting callback URLs or codes into a waiting app, regardless of whether the app handles the sign-in directly or opens your login page.